**Checking a request against a token threshold first**

An application might want to hold back unusually large prompts before they reach `claude-opus-5-6`. That requires a token total in advance of the real Claude API call. The Python SDK supplies it through `client.messages.count_tokens(...)`, which takes the same system prompt and conversation and reports the total as `input_tokens`. The 50,000 limit below is an arbitrary value chosen by the application.

```python
count = client.messages.count_tokens(
    model="claude-opus-5-6",
    messages=messages,
    system=system
)
if count.input_tokens > 50000:
    print("Prompt is larger than this app allows")
```